# Flashcards: tool entries and the tool use prompt in the Claude API

**Front:** How is the text editor tool added to a request?
**Back:** As an entry in `tools` with a date-versioned `type`. It is an Anthropic-schema client tool, like the bash tool, and each such tool has its own accepted fields.

**Front:** Which client tools are declared without a `name`?
**Back:** Computer use and browser use. Each is a client toolset, a single entry that declares a fixed set of member tools.

**Front:** On a client toolset, where does `allowed_callers` go?
**Back:** On the toolset entry, as does `cache_control`.

**Front:** On a client toolset, where does `defer_loading` go?
**Back:** It is set for each member tool.

**Front:** Name four optional properties available on any single tool definition.
**Back:** `strict`, `defer_loading`, `cache_control` and `allowed_callers`. These four are part of a larger set.

**Front:** The Claude API builds a system prompt when a request includes `tools`. What format does that prompt prescribe for a parameter holding a list or an object?
**Back:** JSON format.

**Front:** What does the same prompt prescribe for strings and scalars?
**Back:** They are specified as is. The prompt adds that spaces in string values are not stripped.

**Front:** According to that prompt, must the model's output be valid XML?
**Back:** No. The prompt says the output is not expected to be valid XML and is parsed with regular expressions.